Before giving her team a new reference guide, an engineering manager wants to know whether it deals with the topics that keep surfacing in code review: which fields a record must have, which status words are allowed, how lab and drug codes are identified, and what an error body looks like.

The fhir-developer-skill, part of the experimental Claude for Healthcare plugin in Anthropic's anthropics/healthcare repository, covers each of these for FHIR R4. Its scope includes resource structures and required fields. It lists value sets, the fixed lists of allowed values, for status codes, gender and intent. It covers four coding systems by name: LOINC, SNOMED, RxNorm and ICD-10. For errors, it covers handling with OperationOutcome, the FHIR resource that its examples return when validation fails. She can match each recurring review comment to one of those topics.